The `data` array of `GET /v1/organizations/analytics/cost_report`, the legacy cost report for Claude Enterprise organizations (API key scope `read:analytics`), lists time buckets with the oldest first. There is one bucket for each `bucket_width` interval (`1d`, `1h` or `1m`), and an interval with no data still appears, with an empty `results` list. A single page contains no more than `limit` buckets. Every bucket states its bounds in RFC 3339 format: `starting_at` is inclusive and `ending_at` is exclusive.